**How to re-check connectors in the employment-legal plugin**

The `employment-legal` plugin in Anthropic's anthropics/claude-for-legal repository is set up by the `cold-start-interview` skill. In a normal run, that skill asks which states and countries have employees, reads the handbook and three termination memos as seed documents, and builds a jurisdiction-aware escalation table. It is meant for a fresh install or a CLAUDE.md that still shows `[PLACEHOLDER]` markers, and it also accepts two re-run flags, `--redo` and `--check-integrations`. The second flag is the one for checking integrations alone.

1. Run the skill with the flag:

```
/employment-legal:cold-start-interview --check-integrations
```

2. Expect no interview. The skill repeats only the check called "What's connected?" from Part 0, the part of setup that covers role and integrations.

3. Open the plugin's configuration file at `~/.claude/plugins/config/claude-for-legal/employment-legal/CLAUDE.md` and find the `## Available integrations` table, which this run rewrites.

4. Read the marks. A ✓ means an MCP tool call to that connector actually succeeded, because the skill allows Claude to report ✓ on no other basis. A ⚪ means the connector is configured but untested.

5. For each ⚪, follow the one-line how-to that comes with it to confirm the connection.

A connector that is merely declared in `.mcp.json` does not qualify for a ✓. The skill forbids reporting ✓ from those declarations alone, and it gives the reason: doing so "misleads users into thinking something is wired up when it isn't."